When automated tests can say which tasks went wrong, a Claude API workload need not pay for high effort (the setting for thinking, tool calling, and self-verification) on all of them. Start everything low and escalate only what the tests reject. Two costs come with this: bad work that the checker accepts is never redone, and each task that fails initially takes the wall-clock time of two runs. This approach is the policy of re-running failures at higher effort.